A branded layout and controlled access to tools call for custom UI in one of the example macOS apps built on Zoom's Meeting SDK. For release safety, that example still keeps the default UI as a fallback, while its feature set brings in sharing, annotation and immersive features. In the macOS scenarios file of the Zoom plugin (a partner-built Claude plugin in anthropics/knowledge-work-plugins on GitHub), the example is named the media-rich custom meeting app.